**Our org limits who can use the Claude phone apps. Does that control do anything about people just opening claude.ai in their phone's browser?**

Yes, since Dec 9, 2026. On that date the Claude changelog announced that the mobile access setting for Team and Enterprise plans had been widened. This is the setting that controls access to your organization from the Claude mobile apps, and it now also covers three more things: claude.ai opened in a phone or tablet browser, push notifications sent to the mobile apps, and Claude Duet voice calls. Someone restricted by it is therefore covered when they switch from the app to a mobile browser. The Help Center lists the setting's current limitations.